Docfarm, a Claude marketplace plugin for hosting and sharing documents, supports both teamwork and outside data. Users invite teammates via email to view, comment on or edit documents from any AI agent those teammates use. The plugin's listing also says users can pull data from Notion, Google Drive, Dropbox, Granola, Wispr Flow or other sources directly into their docs.